# FAQ: model and fast mode choices in Claude Code agent view

Agent view (`claude agents`, research preview) lists background sessions and has a dispatch input for starting new ones.

**I typed `/model opus` in the dispatch input. Why isn't it in my settings?**
Choices made there with `/model`, `/effort`, or `/fast` belong to that agent view window. They shape the sessions you dispatch afterward and aren't written to a settings file.

**Which version do these commands need?**
Claude Code v2.1.299 or later is required for `/effort`, for `/fast`, and for `/model` with nothing after it.

**Why did my default model change after I attached to a session?**
Inside an attached session, a typed `/model <name>` or a pick from the picker saves as the default for new sessions. To switch only that session, press `s` in the picker. The session-only model carries over if the session is respawned.

**I entered `/fast on`. Do new sessions get fast mode?**
Check the hint beneath the dispatch input; the agent view header isn't the place to look. Select a model that supports fast mode with `/model` before `/fast on`, and note that a session starts in fast mode only when fast mode is available to you. `/fast off` turns it off.

**Can two sessions use different models?**
Yes. Entering `/model opus`, `refactor auth`, `/model sonnet`, and `run the test suite` in order gives an Opus session followed by a Sonnet session. From the shell, pass `--model` with `claude --bg` to override one session:

```bash
claude --bg --model sonnet "run the test suite"
```